A core facility manager would like one simple rule for every project that passes through, whether it is mouse brain, human blood or a new library method. His draft says to drop any cell with fewer than 500 genes.

The scverse QC guidelines in the single-cell-rna-qc skill of Anthropic's bio-research plugin use nearly that rule, "remove cells with <500 genes", as their example of a fixed threshold, and say such thresholds fail. They give four reasons: different protocols yield different ranges, different tissues have different characteristics, different species have different gene counts, and fixed thresholds are arbitrary and not data-driven. The guidelines favor filtering based on MAD, the Median Absolute Deviation, which is robust to outliers and adapts to the dataset. The manager can still standardize his procedure by fixing how many MADs from the median a cell may fall, so each dataset supplies its own cutoffs.